# Annotating a rubric: what each line asks of a Claude Managed Agents setup

An *outcome* in Claude Managed Agents pairs a deliverable with a rubric. The harness scores every iteration against that rubric, and the agent keeps revising until it passes. This TypeScript rubric is a starting point whose criteria are meant to be adjusted:

```typescript
const STARTER_RUBRIC = `# Report rubric - starter, tune the criteria
- Output is a single \`report.md\` in /mnt/session/outputs/
- Every claim cites a source URL
- Includes a summary table with one row per competitor
- Prices are current as of the run date and each row says where it was read from
- No placeholder text, TODOs, or empty sections remain
`;

await client.beta.sessions.events.send(session.id, {
  events: [
    {
      type: "user.define_outcome",
      description: "Write a competitor-pricing report as report.md",
      rubric: { type: "text", content: STARTER_RUBRIC },
      max_iterations: 5,
    },
  ],
});
```

*The file line* names the same `report.md` as the event's `description` and adds its directory.

*The table and placeholder lines* concern the report's structure: a row for each competitor and nothing left unfinished.

*The citation and price lines* require live pages, which takes configuration outside the event. The agent's `agent_toolset_20260401` entry must have `web_search` and `web_fetch` at `enabled: true` in its `configs` array, where tools are toggled one by one. If the environment uses `limited` networking, the pricing sites must also be in `allowed_hosts`. An empty list leaves both tools returning nothing, and any host added becomes reachable from the sandbox too.

*The wrapper* is `{ type: "text", content: ... }`, with the Markdown string passed as `content`.

*The iteration count* is 5 here by choice. The field may be dropped, in which case 3 applies, and it cannot exceed 20.